Planning keyless Claude API access for a climbing-gym chain's route-description writer, a developer lists two complications: indoor gyms and outdoor trips use separate identity domains, and one domain's issuer can't be reached from the internet. Both affect how issuers are registered for Workload Identity Federation with Idira Secure Workload Access (SWA).

Each SWA trust domain has its own issuer URL and signing keys, so register one federation issuer per trust domain, two in this case.

For the unreachable one, `discovery` mode won't work, because it needs a public issuer. Give Anthropic that domain's public keys through another JWKS source mode (the modes are the ways of supplying those keys). To test reachability, request the domain's `oidc_discovery_url` from outside your network with no credentials.